The Starburst MCP server, which gives Claude a read-only SQL tool through the Starburst plugin, is credited in its Claude marketplace listing with enabling three kinds of work across Starburst catalogs: governed data discovery, lightweight sampling, and execution of analytical queries. The listing also names three controls that the server enforces while this work takes place, which are existing permissions, timeouts, and result-size limits.